**The `availableModels` wording of Claude Code's default-model error**

In Claude Code's "Can't switch to the default model" error, the wording `your organization allows only the models listed in "availableModels"` points to a managed allowlist. Your organization's managed settings contain an `availableModels` list with `availableModelsMatch` set to `"exact"`, and that list leaves out the model the Default option resolves to. Claude Code refuses the switch, so the session continues on its current model. Run `/model` and select an allowed model by name, or ask your administrator to update the setting.